On the 24th of the month, an entire customer support team loses the ability to send messages in Claude at the same moment, including agents who have barely used it. Their admin needs them working again today.

The team belongs to a group with a pooled group budget, a beta feature of Claude Enterprise plans that gives a group one shared monthly amount. When that pooled budget is used up, usage pauses for every member of the group until the budget is raised or it resets for the new month.

The admin doesn't have to wait for the reset. As an Owner, Primary Owner, or custom role with the Billing permission set to "Can manage," he opens Organization settings > Usage, selects "Edit limits" in the group's row menu on the "By group/tier" tab, and enters a higher amount. Members can send messages again right away.